# Operations FAQ: certificate upkeep for Claude Enterprise MCP tunnels

An MCP tunnel stack in Claude Enterprise involves a certificate authority (CA) and a server certificate for the stack's proxy. Upkeep depends on which certificate option the install uses: a setup token, your own CA, or your own server certificate.

**We use a setup token. Is any certificate task left to us?**
Yes, one: replacing the CA. The stack's setup component creates and adds the CA, and it issues and renews the server certificate, with the CA key in the deployment. You still have to replace the CA in time for its expiry deadline.

**Does CA replacement apply to the other options too?**
It applies under all three. No option takes that job off your list, so track the expiry deadline whichever one you chose.

**We issue our own server certificate. Who renews it?**
You do. That option leaves the CA key in your own certificate system, and you issue, check and renew the server certificate. You also created the CA, which an Owner (Owner or Primary Owner) added in claude.ai.

**Can a running install move to a different option?**
Yes, by way of a new install: the second install replaces the first.

**Was the setup token the right pick for us?**
It was if none of the reasons for your own certificates applies. That means the deployment can have a setup token and reach `api.anthropic.com`, the CA key may be in the deployment, you don't deploy with `kubectl apply` or Kustomize, and no clusters need to share one CA.